**A renewed MCP tunnel certificate is deployed on Kubernetes: what to do before testing**

Before the tool-call test, every cluster has to quit serving the previous certificate. This applies to a Claude Enterprise MCP tunnel on Helm while you replace the certificate authority (CA) of a server certificate you supplied; `kubectl apply` and Kustomize installs use the same Helm steps. You are waiting for two things: the end of the rollout, and no old pod in this listing.

```bash
kubectl -n mcp-tunnel get pods -l app.kubernetes.io/component=gateway
```

The per-cluster command that starts the rollout is:

```bash
kubectl -n mcp-tunnel rollout restart deployment/mcp-tunnel
```